**Worked example: replacing an expiring certificate by hand**

The 90-day server certificate on Priya's MCP tunnel is close to expiry. Her tunnel (Claude Platform, research preview) came from Anthropic's Helm chart without programmatic access, so no cert-renew CronJob will do this for her.

She considers pointing `tls.cert_file` and `tls.key_file` under `gateway.config` at new paths. That would be ignored: although `gateway.config.*` passes through to the proxy's configuration file (useful for `log_level`, `upstream.tls` or `upstream.allowed_ips`), the chart always sets those two fields and `listen_addr` itself. The new certificate goes in through the Secret.

She changes into the `mcp-tunnel/` directory she kept after install. The CA there must be reused, not regenerated.

```bash
export TUNNEL_DOMAIN=YOUR_TUNNEL_DOMAIN_HERE
openssl req -new -key data/tls.key -out /tmp/server.csr \
  -subj "/CN=${TUNNEL_DOMAIN}"
openssl x509 -req -in /tmp/server.csr \
  -CA data/ca.crt -CAkey data/ca.key -CAcreateserial \
  -out data/tls.crt -days 90 -extfile data/tls.ext

kubectl -n mcp-tunnel create secret generic mcp-tunnel-cert \
  --from-file=tls.crt=data/tls.crt --from-file=tls.key=data/tls.key \
  --dry-run=client -o yaml | kubectl apply -f -
```

The proxy hot-reloads the certificate from the Secret mount.

To check the whole path, Priya uses a tunnel URL in a Managed Agent session; a Messages API request would serve equally. The pattern is `https://<route>.<your-tunnel-domain>/<path>`, combining a key from `gateway.config.routes` with the path the upstream server serves. Her cluster still runs the sample `hello-mcp` server, so she uses `https://echo.<your-tunnel-domain>/mcp`.

Had the check failed, her next step was `kubectl -n mcp-tunnel logs deploy/mcp-tunnel -c mcp-proxy`, followed by the same command with `-c cloudflared`.